Among HubSpot, Mail and Google Calendar, only a HubSpot outage halts the daily call list in Anthropic's Small Business plugin, since leads can't be scored without CRM data; the owner is told. Losing Google Calendar removes just the calendar-blocking step, with a note saying so. Losing Mail removes email context and follow-up drafts while calendar blocking goes ahead, and the output reads "Mail not connected — email context and follow-up drafts skipped". These fallbacks are written into the `call-list` skill.